**First host (Docker Compose, MCP tunnels)**

The first host of a Claude Enterprise MCP tunnel on Docker Compose is the host that you set up first. It is where the setup component ran, with one exception: a deployment that uses your own server certificate. Hosts added afterward use the first host's server certificate and certificate authority (CA). On those added hosts, don't run setup and don't schedule renewal.